**Three error codes about time, rate and availability**

`execution_time_exceeded`, `too_many_requests` and `unavailable` can come from either sub-tool of the Claude API code execution tool, `bash_code_execution` or `text_editor_code_execution`.

- `execution_time_exceeded`: the call went past the maximum execution time.
- `too_many_requests`: the rate limit for tool usage was exceeded.
- `unavailable`: the tool is temporarily unavailable.

Programmatic tool calling adds a separate 90-second wall-clock limit on each REPL cell. That feature needs `code_execution_20260120` or later and is not available on Claude Haiku 4.5.